**To make a tool argument mandatory for Claude, I was going to add `"required": true` to that argument. Correct?**

Not in this shape. In a Claude Messages API tool definition, `required` is an array of parameter names, and it sits beside `properties` inside `input_schema`, the object that describes the tool's arguments. `input_schema` has the `type` `"object"`. Every parameter is an entry under `properties` with its own `type` and `description`:

```json
"input_schema": {
  "type": "object",
  "properties": {
    "location": {"type": "string", "description": "City name"}
  },
  "required": ["location"]
}
```

Here `location` is defined once under `properties` as a string described as "City name", and its name is then listed in `required` to mark it mandatory.